A logistics company's IT lead, Tomasz, has a ticket that reads: "Only admins should approve what Claude can do in our Microsoft 365." His staff use Anthropic's remote Microsoft 365 connector, some in Claude Desktop on 3P and some in claude.ai.

He can require assignment on the connector app, which makes Microsoft Entra accept only administrator consent for its permissions. The order of the steps matters, because only assigned users can get a token:

1. In the Microsoft Entra admin center, go to **Enterprise applications** and open **M365 MCP Server for Claude**.
2. Under **Users and groups**, add every user or group that uses the connector in Claude Desktop or claude.ai. People who only read mail, calendars or files belong on this list too.
3. Under **Properties**, set **Assignment required?** to **Yes**.

Since his tenant has claude.ai users, Tomasz also repeats the change on **M365 MCP Client for Claude**.